A developer building a travel booking assistant in C# has written a `while` loop around Claude API calls. Each pass checks whether Claude asked to search flights, runs the search, sends the result back and repeats. The loop has grown harder to maintain as hotel and car rental lookups were added.

This cycle of running requested tools and returning their results is a tool execution loop, and the Anthropic C# SDK can run it automatically with `BetaToolRunner`. The runner is a beta feature built for tool use through the Messages API. It lives in `Anthropic.Helpers.Beta`, the namespace that also holds the SDK's other beta helper utilities, so the file needs this directive:

```csharp
using Anthropic.Helpers.Beta;
```

Importing only `Anthropic.Models.Messages` will not bring the runner into scope, since that namespace holds the non-beta request and response types.